A supervising attorney in an immigration clinic often sees students finish a planning step and then stall, unsure whether to write, call the client or come to her. She wants the research plan to end with clear choices without making the choice itself.

The research-start skill in the legal-clinic plugin of Anthropic's claude-for-legal repository tells Claude to close with a next-steps decision tree, a set of options for what to do next, per `## Outputs` in CLAUDE.md. The tree has five default branches:

- draft the X
- escalate
- get more facts
- watch and wait
- something else

Claude is instructed to customize the options to what the skill just produced, because the defaults are "a starting point, not a lock-in." The decision stays with a person. In the skill's words, "The tree is the output; the lawyer picks."